**My Managed Agents research agent runs entirely on Opus and spends most of its tokens reading web pages. Is there a cheaper layout?**

Split the job across two agents in a multiagent session of Claude Managed Agents (beta). A worker, such as a "Web researcher" on `claude-haiku-5-5`, takes the searching, reading and extracting, which uses many input tokens and little hard reasoning. A lead on `claude-opus-5-6` plans the work, verifies what comes back and writes the synthesis.

In the Python SDK you create each one with its own `client.beta.agents.create(...)` call, then list the worker in the lead's roster of agents it may delegate to. The worker runs on its own `model`, `system` and `tools`, and its tokens are billed at its own model's rates.